The Message Batches API priming pattern for prompt caching ends with a timing step. After a batch holding a single request has written the shared prefix to the 1-hour cache, the rest of the requests with that prefix should be submitted as soon as that job is complete. Knowing when it completes is the developer's responsibility, so the job has to be monitored. Cache hits for the remaining Claude requests are still best-effort.